With an empty file open, a climbing gym's part-time developer plans a script that submits route descriptions for rewriting, waits for Claude to finish them all and prints the output. She wants the top of the file right before writing any logic.

A start-to-finish script for the Message Batches API, Claude's asynchronous way to process many Messages API requests, begins with four imports and a client in the Anthropic Python SDK:

```python
import anthropic
import time
from anthropic.types.message_create_params import MessageCreateParamsNonStreaming
from anthropic.types.messages.batch_create_params import Request

client = anthropic.Anthropic()
```

The two types live in different modules. `Request`, from `anthropic.types.messages.batch_create_params`, pairs a `custom_id` with `params`. `MessageCreateParamsNonStreaming`, from `anthropic.types.message_create_params`, holds those params, such as the model, `max_tokens` and the messages. The `time` module supplies the pause between status checks, and `client` gives access to `client.messages.batches`.